When a Zoom app manages the meetings of users in a sub account, one classic OAuth scope spans creation, retrieval, listing, updates and deletion. The same permission reaches meeting status updates, past meeting instances, in-meeting controls, meeting tokens, invitations and invite links. Described as "View and manage sub account's user meetings", it appears as `meeting:master` in the Zoom plugin of the anthropics/knowledge-work-plugins repository.